**Q: We're going back and forth on our team. Some of us want to port the old system to a new language piece by piece, and others want to start over with a new design. What would the code-modernization plugin hand us in each case?**

The piece-by-piece port is `modernize-transform`. It gives you a plan you approve, tests that pin the old behavior, an idiomatic rewrite in the new technology, and proof: old and new code run on the same inputs and a script compares them.

Starting over on a new architecture is `modernize-reimagine`. It mines a spec from the existing code, produces an architecture that is reviewed and approved, and then scaffolds services with executable acceptance tests. Both are build commands in Anthropic's code-modernization plugin for Claude Code.